A wrong figure appears on a task board inside an email agent's chat, and a newly hired engineer spends the morning reading display code to find who changed it. She needs a map of which code reads the data and which code writes it.

If the project follows the UI State and Components Specification from the email-agent demo in anthropics/claude-agent-sdk-demos, the directions are fixed by its architecture. UI state, the persistent application data, sits in a database in the middle. The components in the user interface (React views such as a chart, table or timeline) read from it. Three kinds of code write to it: actions, listeners, and component lifecycle code.

Her search should therefore cover those three writers. The third is easy to miss, because a component's lifecycle code can write state even though its on-screen rendering is a reader.